**Q: What happens to Claude Tag if I delete the message that started a Slack thread it's working in?**

Claude stops working in that thread, and the session, meaning Claude's working conversation there, closes. This applies only to the thread's first message. Deleting a later reply behaves differently: the deletion doesn't reach Claude at all, and Claude still acts on the original text it already read.

If you only want to change direction, leave the first message in place and post a new reply such as "ignore that, do X instead". If you want a clean session, start a fresh thread and mention `@Claude` there.